An order-tracking agent that asks for ten small pages of results, one Claude model call each, spends its wait on the number of calls in its loop. Four changes address that on the Claude API: have the tool return more per call, prefetch what the application already knows, move steps out of the loop and into code, or use programmatic tool calling. Larger pages raise the input token count, and prefetching can push back the moment the user first sees output, so both effects need watching.